**Q: What accounts and credentials do I need before the Agent SDK Workshop? There's an incident investigation scenario, so I figure I have to hook up our monitoring system.**

No monitoring hookup is needed. The Agent SDK Workshop, which teaches the Claude Agent SDK for Python, has two requirements: Python 3.10 or later and an Anthropic API key. The Python minimum exists because the SDK uses modern type syntax. Every tool that the workshop's agents call is backed by local mock data, including the tools in the incident investigation scenario. That means you need no external services and no extra credentials beyond the one API key. If your machine has an older Python, install 3.10 or newer before you start.